An infrastructure administrator runs Claude Code's self-hosted runner on Linux machines. A cleanup script fires when each session ends and launches a log upload in the background. Since an update, some uploads stop partway whenever the script runs long.

Claude Code 2.1.333 changed this behavior. On the self-hosted runner, a `SessionEnd` hook that passes its time limit on some Linux hosts now also ends the background programs it started. Putting the upload in the background therefore does not let it outlive a hook that overran on those hosts.

The changelog gives two ways out: make the `SessionEnd` hook finish in time, or use the post-session hook instead. Because the uploads can be slow, the administrator moves them to the post-session hook.